**Q: I'm an analyst and I spend way too long turning filings into investment memos. Is the Claude add-in for Word any use for that, or is it really a lawyers' tool?**

Finance memo drafting is one of the example use cases for Claude for Word, alongside legal contract review. You can ask it to build out investment memos and finance writeups inside Microsoft Word. For prose, try "Draft the Investment Thesis section with three points, pulling the numbers from the uploaded 10-K." For a table, try "Populate the summary table with revenue, gross margin, and FCF for the last three years," where FCF means free cash flow.

Check the figures before the memo circulates. Claude for Word is not recommended for replacing financial judgment or for audit-critical documents without verification.